`/v1/messages` is the applicable endpoint for the data handling eligibility of PDF support, the Claude Platform feature for asking Claude about the text, pictures, charts and tables in PDF files. At this endpoint, PDF support is eligible for zero data retention, although restrictions apply to Covered Models. It is eligible for HIPAA as well, on the condition that the PDF is sent inline through the Messages API. A PDF that comes through the Files API does not meet that condition.